**Retention cheat sheet for the S3 Case bucket?**

*How long does each file type in the Enterprise Frontier Safeguards bucket stick around, and what can I change?*

On Amazon S3, for this beta feature:

| Prefix | Expires after |
| --- | --- |
| `transcripts/flagged/` | Up to 30 days |
| `review-cases/`, `review-notices/`, `review-responses/` | 2,555 days (about 7 years) by default |

To keep Safety Cases, Safety Notices or responses longer, set `ReviewExpiryDays` (CloudFormation) or `review_expiry_days` (Terraform) when you deploy the setup file. Once one of those files expires or is replaced or deleted, it remains as a noncurrent version for up to that many days. For Transcripts that you need longer, copy them to other storage, and leave the lifecycle rules alone.